**One more step after a Go build of the Claude CLI**

Building `ant`, the Claude API's CLI, with `go install` (Go 1.26.11 or later) may leave one task undone: the folder holding the new binary has to be on `PATH`. Check whether it is listed there, and if it is missing, run this line:

```bash
export PATH="$PATH:$(go env GOPATH)/bin"
```

The folder being added is the `bin` directory under `GOPATH`, written `$(go env GOPATH)/bin`, which is where `go install` places the executable.